The Databricks Genie connector, which makes Databricks Genie available to Claude over MCP, lists five tools on its Claude marketplace page:

```
genie_ask
genie_poll_response
genie_get_query_result
genie_cancel_response
view_ask
```

Four of the names begin with the prefix `genie_`. The remaining one, `view_ask`, does not, and it is one of two tools for asking Genie a question, the other being `genie_ask`.